**Can a Workspace Admin spin up additional workspaces on Claude Platform, or is that someone else's job?**

Creating workspaces is reserved for organization admins. Workspace Admin is a role inside a particular workspace, covering that workspace's settings and members; holding it doesn't make you an organization admin. If you need a new workspace, ask an organization admin to create it.

Access to the new workspace isn't automatic for everyone, either. Members with the organization user or developer role must be added to it by an admin. Organization admins receive Workspace Admin access to all workspaces automatically, and organization billing members receive Workspace Billing access the same way.